**`disabledBuiltinTools` and `builtinToolPolicy`**

`disabledBuiltinTools` and `builtinToolPolicy` are the Claude Desktop on third-party (3P) configuration keys for limiting tools in Code sessions. Code is the Claude Code interface embedded in the app. `disabledBuiltinTools` removes tools from sessions, while `builtinToolPolicy` requires approval for them. An administrator sets either key in the place where the organization's devices get their configuration.